# Walkthrough: splitting an Opus 4.8 workload between Fable 5.1 and Claude Sonnet 5.5

A publishing team runs two jobs on Opus 4.8 through the Claude API: manuscript analysis and a tool-calling link checker. Both send this setting, which Opus 4.8 and Opus 4.7 accept:

```json
{"thinking": {"type": "disabled"}}
```

**Job 1: analysis moves to Fable 5.1.** The setting now returns a 400, and no effort level changes that. The rule covers Fable 5/5.1/5.2 and Mythos 5/5.1/5.2, and the remedy is to remove the `thinking` parameter altogether.

A teammate proposes `thinking: {type: "enabled", budget_tokens: N}` with a small number, plus a low `temperature`. Each is a further 400. Fixed budgets and the sampling parameters `temperature`, `top_p` and `top_k` are removed on Fable 5/5.1/5.2, and equally on Claude Opus 5.6, Claude Sonnet 5.6, Claude Opus 5.5, Claude Opus 5, Opus 4.8 and Opus 4.7. The one exception is that Claude Sonnet 5.6 can accept a default sampling value before API version `2026-10-21`. The successor to budgets is `thinking: {type: "adaptive"}`, and sampling parameters are simply deleted.

**Job 2: the link checker moves to Claude Sonnet 5.5.** Here `disabled` fails too, but the error supplies the substitute: `To turn thinking off on this model, send "thinking": {"type": "between_tools"} instead of {"type": "disabled"}.` The team adopts it:

```json
{
  "model": "claude-sonnet-5-5",
  "max_tokens": 2048,
  "thinking": {"type": "between_tools"},
  "messages": [{"role": "user", "content": "Check the links in chapter 3."}]
}
```

Claude Sonnet 5.5 now responds without thinking first. The checker's response code keeps its branch for thinking blocks, because the model's short updates between tool calls still arrive in that form. Leaving thinking on at a lower effort would have been the other valid choice.